Spaces, a number, a tab, then the text: each line of a saved file takes this shape when an application sends it to Claude, beneath one header line that gives the path.

```text
"Here's the content of /memories/customer_service_guidelines.xml with line numbers:\n     1\t<guidelines>\n     2\t<addressing_customers>\n     3\t- Always address customers by their first name\n     4\t- Use empathetic language\n..."
```

This example is the `tool_result` content that answers `view` on a file path in the Claude API memory tool, which Claude 4 and later models support.